# Decision guide: choosing a filter for a Glean search

The enterprise-search skill in anthropics/claude-tag-plugins narrows a call to Glean's `POST /rest/api/v1/search` through the `requestOptions` object. The field to use depends on what the restriction is. A datasource here means the app a document comes from.

**One app only.** Set `datasourceFilter` to a string such as `"slack"`.

**Several apps.** Set `datasourcesFilter`, with the plural name, to an array of strings such as `["confluence", "gdrive"]`.

**A structured condition.** Use `facetFilters`, an array of FacetFilter objects. Each one names a facet in `fieldName` and lists its `values`. The facet `datasource` is supported on every backend. Real Glean also accepts `type`, `tag`, `author`, `last_updated_at` and datasource-specific facets.

**Either of two values, or both of two conditions.** Values placed inside one FacetFilter are OR'd. Separate entries in `facetFilters` are AND'd. Every value pairs a `value` with a `relationType`, which is `EQUALS`, `ID_EQUALS`, `LT`, `GT` or `NOT_EQUALS`.

**In every case.** Include `facetBucketSize`, the maximum number of facet buckets to return. Real Glean requires it, and backends that ignore facets are unharmed by it, so the skill's API reference says to always send it.

This body matches documents from either Slack or Jira, because both values sit in one filter:

```json
{
  "query": "vacation policy",
  "requestOptions": {
    "facetBucketSize": 10,
    "facetFilters": [
      {
        "fieldName": "datasource",
        "values": [
          {"value": "slack", "relationType": "EQUALS"},
          {"value": "jira", "relationType": "EQUALS"}
        ]
      }
    ]
  }
}
```